Pulling sales data from HubSpot automatically and preparing meeting briefs from a user's calendar are tasks Anthropic said, on May 1, 2025, that Claude can handle from within a conversation. They depend on a service whose pre-built workflows connect thousands of apps. That service is Zapier, and Claude reaches those apps, along with the user's own custom workflows, by way of the Zapier Integration.